**Version and beta headers across platforms**

A team that moves an environment-creation call between the Claude API, Claude Platform on AWS and Google Cloud (Anthropic managed) changes the URL and credentials, but not the version or beta values. Creating an environment with `POST /v1/environments` is in beta, and the example request for each of the three platforms names API version `2026-10-21` in the `anthropic-version` header and selects the beta with `anthropic-beta: managed-agents-2026-04-01`.